**Q: Installing C# LSP for Claude Code. Plugin alone enough?**

No, the C# LSP plugin also needs csharp-ls, the language server that powers it, and you install that separately. There are two ways to get it. One is as a global dotnet tool:

```
dotnet tool install --global csharp-ls
```

The alternative is brew:

```
brew install csharp-ls
```

Either command covers the server, so pick one. The remaining requirement is .NET SDK 6.0 or later. With the plugin, the csharp-ls server and a suitable SDK in place, Claude Code automatically provides its enhanced C# support.